**Q: Total beginner here. People keep saying "an install" when talking about our Claude Enterprise MCP tunnel. What is that, and what runs in it?**

An install is a single deployment of the tunnel stack, either in a cluster or on a host. The stack is the set of containers in your network that lets claude.ai reach your private Model Context Protocol (MCP) servers. A typical install has three parts:

| Part | Job |
|---|---|
| `tunnel-client` | Uses a connect token to open outbound connections to Anthropic |
| `mcp-proxy` | Looks at each request's hostname and matches it to a route, the named pointer to one MCP server |
| `setup` | Manages the proxy's server certificate, from creation through renewal |

These are also called the tunnel client, the proxy and the setup component.